`cowork_remote`, `claude_tag` and `claude_projects` are `product_surface` values, meaning product identifiers, on the Compliance API's remote session endpoints (`/v1/compliance/apps/sessions/remote`) for Claude Enterprise organizations. `cowork_remote` marks Cowork sessions in Anthropic-managed cloud environments, including sessions started on claude.ai web or mobile and cloud runs of Cowork scheduled tasks. `claude_tag` marks Claude Tag sessions started in Slack. `claude_projects` marks sessions in the new projects experience, covering a project's conversation and its threads. Coverage of the latter two is in beta.